Claude Code work in one repository, or across repositories, can be attributed to a Claude Enterprise project through a settings file. Use the repository's `.claude/settings.json` for the first case and `~/.claude/settings.json` for the second. Open the project in Claude, copy the ID after `/project/` in the URL (leaving off any question mark and what follows), and set it as `attributionProject`:

```json
{ "attributionProject": "PROJECT_ID" }
```

With a repository file, nothing changes until the user trusts the folder at Claude Code's prompt. Check the syntax after editing: invalid JSON, even one stray comma, can break Claude Code on that machine.